The discover-brand skill in Tribe AI's Brand Voice plugin for Claude Cowork tells Claude what to do when a platform returns zero results. Claude should try broader queries such as "marketing" or "sales" and check whether the platform is actually connected and authenticated. It should also note the gap in the discovery report, since the absence of content on a platform is itself useful information.